**Q: If the API remembers which model to route my conversation to, it must be storing my prompts somewhere. Correct?**

Not the content. Sticky routing is the part of the Claude API's server-side fallback beta that sends later requests in a conversation straight to the fallback model that answered. What it keeps is a hash of the conversation's start and the model's ID. The conversation's content isn't stored for it.

Two configurations record nothing at all: zero data retention (ZDR) and customer-managed encryption keys. The consequence is that requests under either one get no sticky routing, so an earlier fallback answer doesn't send them directly to the fallback model.